**How `scan_unavailable` differs from `scan_did_not_finish`**

`scan_unavailable` on an `errored` Plugins API content scan means that the scan could not run or that its result is unavailable at the moment. Check the unavailable result before any other action; that check begins by reading the version again after a few minutes. `scan_did_not_finish` is a different `reason`: the scan did not finish, or its result is no longer available. It calls for getting a new scan.